**Postponing sign-in until a tool needs the account**

Someone who adds an OAuth-based connector to Claude is normally asked to sign in immediately, before any tool has run. A developer can delay that step: the MCP server accepts Claude's connection, returns its tool list, and serves calls to tools that work without the person's account, all before any login. OAuth begins only at the first call to an account-dependent tool. The pattern is named lazy authentication, and it also goes by mixed auth.